A buyer is in a hurry to get quotes on a bracket after the current vendor shipped bad parts. The drawing in the document library shows one revision letter, and the plant's business system lists a different one. She would like to send the package anyway and sort it out later.

The `supplier-escape-to-alternate-source` skill in the Claude for Manufacturing plugin does not allow that. When the drawing revision in the library disagrees with the ERP (the plant's enterprise resource planning system), it is a hard stop at step 4, the step where `supplier-quote-request` builds the request for quote for an alternate source. The skill calls sending the wrong revision "the classic expensive error this exists to prevent." The package is meant to carry the drawing and specification at the verified current revision.